Text from an MCP (Model Context Protocol) tool can arrive as a plain text block or inside an embedded text resource, and either way Claude receives an ordinary Messages API text block. For plain text, an MCP `TextContent` block, the output is:

```python
{"type": "text", "text": block.text}
```

For an `EmbeddedResource` whose `resource` is a `TextResourceContents`, the output is:

```python
{"type": "text", "text": block.resource.text}
```

The second rule covers text resources only. Both conversions belong to `tool_result_content`, the helper in the Python "Build an MCP client" tutorial, written for MCP Python SDK 2.4.0 or higher.